**Q: A teammate says I can write `64_000` in a Claude Code environment variable that expects a whole number. Right?**

Your teammate is correct, starting with Claude Code 2.1.211. That version updated the integer environment variables, the ones that hold values such as timeouts, token budgets and retry counts, to accept two more spellings. One is the digit-separator form, as in `64_000`, where an underscore groups the digits. The other is scientific notation, as in `1e6` for one million. So a token budget or a timeout can be written in whichever of these forms is easier to read, provided you run 2.1.211 or later.